A data analyst at a contract research organization wants to pull the list of comparable studies into a script without copying it out of a long document.

The clinical-trial-protocol skill in Anthropic's anthropics/healthcare GitHub repository saves its work in waypoints, which are files in the `waypoints/` directory. Steps 0 and 1, which collect intervention information and research similar trials, write JSON waypoints. The skill describes these as structured data for programmatic access, small in size (1-15KB) and easy to parse and reference.

Two JSON files hold this early material:

```
waypoints/intervention_metadata.json
waypoints/01_clinical_research_summary.json
```

The first contains intervention info, status and initial context. The second contains similar trials, FDA guidance and recommendations, so it is the one the analyst's script should read. Steps 2, 3 and 4 write markdown waypoints instead.